A procurement software team works inside a large parent company whose central IT group manages the AWS Organization. The team serves Claude to its customers through Amazon Bedrock and fears that a company-wide enrollment could change its account's settings one day.

As an Enterprise Frontier Safeguards (EFS) platform, offering customer-controlled storage of retained prompts and responses, the team handles this by opting its account out of two programs. Turning off both EFS and Enterprise Data Controls keeps the account from inheriting them if the AWS Organization enrolls. The AWS CLI command runs twice:

```bash
aws bedrock put-trusted-access-program-account-enrollment \
  --program-identifier anthropic-efs \
  --opt-in disabled \
  --region us-east-1

aws bedrock put-trusted-access-program-account-enrollment \
  --program-identifier anthropic-edc \
  --opt-in disabled \
  --region us-east-1
```

The identifier `anthropic-efs` covers EFS, and `anthropic-edc` covers Enterprise Data Controls. Both matter, so running one command leaves the job unfinished. EFS should be on only for eligible customers' projects.